**Asking for the outcome of a background job**

Kofi maintains a nightly script at a logistics firm. The script holds the identifier of a job that Zoom is running in the background, and he needs a way to come back and ask how it turned out.

The CRM tag of the Zoom Revenue Accelerator API includes one endpoint for this. It polls the result of an async task, meaning work that completes separately from the request that started it. The task's identifier goes in the path in place of `{taskId}`:

```
GET https://api.zoom.us/v2/zra/crm/tasks/{taskId}
```

Its operation ID, the name used in Zoom's OpenAPI document, is `getAsyncTask`, and its summary reads "Poll async task result". The Zoom plugin in `anthropics/knowledge-work-plugins` lists it in the Revenue Accelerator reference, which recommends looking up the exact scopes on the API Hub operation page.